A platform engineer copied one long verb list onto every resource in a hand-written Role, and a reviewer flagged the line for the warm pool as too broad. The Role belongs to `cma-dispatcher`, which gives each session of a CMA environment its own sandbox pod through Kubernetes Agent Sandbox. This install uses the claim path, `-claim-mode sandbox_claim`.

The reviewer is right. On the claim path the dispatcher creates a SandboxClaim that names a pool in `spec.warmPoolRef`, and session pods come from that pool's template. For the pool objects themselves, the namespaced Role needs a single verb: `get` on `sandboxwarmpools` in the `extensions.agents.x-k8s.io` API group. The engineer can strip create, list, watch, delete and patch from that line.

This holds for the claim path only, which exists on `v1beta1` alone. With `-claim-mode direct` the dispatcher uses no warm pool and needs no warm-pool access at all.